Marcus maintains a Claude agent that investigates why more payments are failing in an online store. The agent has 60 tools, including tools for GitHub and Slack. When he inspects the traffic, he sees all 60 tool definitions in every request, although most requests need only 2 or 3 of those tools.

That is how an agent behaves without tool search: every request carries every definition. With tool search, Claude looks tools up when it needs them. In Marcus's agent, Claude looks up the GitHub tools only when it is ready to open an issue about the bug, and only those tools' definitions are added to what Claude reads.

He enables it by adding the `tool_search_tool_bm25_20251119` tool that Anthropic provides and marking the occasional tools with `"defer_loading": True`. The lookup step trades a little speed for fewer tokens.